A Zoom app that needs to change only one person's video has a different job from an app that takes over everything shown in the meeting. The Zoom Apps Layers API has a mode for each. Control over the entire meeting view belongs to immersive mode, and changes limited to the user's own camera feed belong to camera mode. This contrast of scope comes from the camera mode example in the `zoom-apps-sdk` skill of the Zoom plugin, a partner-built plugin in the `anthropics/knowledge-work-plugins` GitHub repository.